**Handing Python functions to Claude in an agent loop**

A developer who has ordinary Python functions and wants Claude to call them repeatedly first decorates each one with `@beta_tool`, then collects them in a list. That list, a model name, a `max_tokens` value and the starting messages go to the Anthropic Python SDK's beta tool runner, `client.beta.messages.tool_runner`. The November 24, 2025 Claude Cookbook compaction tutorial uses this form, with `max_tokens=4096` and no compaction setting, as its baseline.

```python
import anthropic
from anthropic import beta_tool

@beta_tool
def get_next_ticket() -> dict:
    """Retrieve the next unprocessed support ticket from the queue."""
    ...

client = anthropic.Anthropic()
MODEL = "claude-sonnet-4-6"
tools = [get_next_ticket]
messages = [{"role": "user", "content": "Begin by fetching the first ticket."}]

runner = client.beta.messages.tool_runner(
    model=MODEL, max_tokens=4096, tools=tools, messages=messages
)
```